**When allowed API hosts overlap the token endpoint in Claude Tag**

A Claude Tag authorization server connection is refused when the list of API hosts reaches the token endpoint's own host and the endpoint's address lacks a folder of its own. The overlap can be direct, with the same host typed into **Allowed API hosts**, or indirect, through a wildcard broad enough to match it. A token endpoint at `https://auth.example.com/token` with `auth.example.com` allowed is one such case. The console reports this as "The allowed hosts can't include the token endpoint's host".